Marta runs the books for a design agency on Claude Enterprise. One designer's spending cap went up after an automatically approved request, and she wants to know what the cap becomes once the increase ends.

The agency manages caps with the Anthropic Terraform provider, which is in public beta. Its `anthropic_beta_spend_limit` resource has a read-only `auto_raise` attribute describing such a temporary increase, and inside it `reverts_to` says what the revert does. There are two read-only variants. The `amount` variant means the member's earlier per-user amount is restored. The `inherited` variant means this limit is removed so that an inherited one applies again.

Marta checks which variant describes the designer's limit. Anthropic reverts the limit some time after `auto_raise.expires_at`. If someone sets a different amount before then, the raise ends for good, `auto_raise` becomes `null`, and no revert happens.